**Q: We fixed a bug in a skill inside a plugin we ship through the org-plugins folder. What's the procedure for getting the fix to our Claude Desktop users?**

Two edits are needed. For a plugin deployed to Claude Desktop on 3P through the system-wide `org-plugins/` directory, update the plugin's files, then change the `version` string in `version.json`. That file sits at the top of the plugin's folder and holds the version that triggers updates:

```json
{"version": "1.2.3"}
```

Users receive the change the next time they launch Claude Desktop. Note that the string to change is the one in `version.json`, a separate file from the `.claude-plugin/plugin.json` manifest. For a plugin with no `version.json`, Claude Desktop uses the folder's modification time instead.